Stopping running work is the step that opens the maintenance window in a self-hosted Claude Managed Agents upgrade, the period in which your server is unavailable while you switch releases. Order matters in this step: stop the sandboxes while the server is still running. Otherwise, the sandboxes lose any memory store files that they haven't saved.